**What details does Anthropic need from me to look into a stuck AWS account link?**

Three details: your organization's name, the ID of the account, and the exact message that you got. You can send them to your Anthropic account team or to Anthropic support, since either one is a valid contact for linked cloud account problems.

The list stays the same across clouds. A linked cloud account can be an AWS account, a Google Cloud project, or an Azure subscription that you link in the Verification Portal, and a help request for any of them should carry those three items. Copy the message word for word. "Account limit reached" and "This account is already linked somewhere else" are different problems, and a paraphrase such as "linking failed" doesn't say which one you hit.